Dual context isolation is the math-olympiad skill's term for keeping two things hidden from every verifier of a proof. The first is the solver's thinking trace, which the skill says biases a verifier toward agreement. The second is the verdicts of other verifiers, withheld because social proof also biases. As a result, "Each verifier thinks it's first." The skill belongs to Anthropic's claude-plugins-official repository and solves competition math problems.